Oliver's portfolio system can identify accounts, look up a current value and run reports, but its tools return no holdings or performance. He asks how his review prep can still cover results.

For such a system, the pre-meeting skill of Anthropic's Claude for Financial Advisors plugin follows `partials/rules/report-only-systems.md`. For performance, drift, gains, fees or flows, it runs the system's report for the review period: QTD for a quarterly review, YTD or 1yr for an annual one, and the advisor's window for an ad hoc one.

If no report can be run, or none returns data for the period, the skill degrades explicitly. It states the AUM figure it has and marks performance, drift, fees and flows "— pending [system] report", rather than presenting AUM as the full portfolio picture. Where the custodian is connected, the AUM figure is the custodian's.